# How to set up an unattended job with the TypeScript Agent SDK

A scheduled job has nobody to answer prompts or notice a long run. Five `query()` options in the TypeScript Agent SDK suit that case.

```typescript
import { query } from "@anthropic-ai/claude-agent-sdk";

for await (const message of query({
  prompt: "List the TODO comments in src/",
  options: {
    maxTurns: 10,
    maxBudgetUsd: 2,
    permissionPrompts: "none",
    persistSession: false,
    outputFormat: {
      type: "json_schema",
      schema: {
        type: "object",
        properties: { todos: { type: "array", items: { type: "string" } } },
        required: ["todos"],
      },
    },
  },
})) {
  console.log(message);
}
```

1. **Cap the turns.** `maxTurns` is the maximum number of agentic turns. Its default is `undefined`.
2. **Cap the spend.** `maxBudgetUsd` stops the query once the client-side cost estimate reaches the given amount in US dollars. The estimate can pass that value, so pick a number below your real ceiling. Only this call's spend counts, and totals restored from a resumed session are excluded.
3. **Decide about prompts.** With `permissionPrompts: "none"`, calls that would have prompted are denied. The default, `"host"`, sends prompts to your `canUseTool` callback or to the MCP tool named in `permissionPromptToolName`. The option requires Claude Code v2.1.259 or later.
4. **Skip the transcript if the job is disposable.** `persistSession` defaults to `true`. With `false`, Claude Code writes no transcript to disk, and the session can't be resumed afterward. Some session files are still saved to disk.
5. **Ask for structured output.** `outputFormat` takes `{ type: 'json_schema', schema: JSONSchema }` and defines the format of the agent's result.